**I've got a powerful Linux workstation with an NVIDIA card, plus an Apple silicon Mac. How do I let Claude Science use everything they have?**

Connect each machine with remote control, a way of connecting a machine to Claude Science that is set up by running one command on it. On an Apple silicon Mac or a Linux computer, this lets code use all the cores and memory, use the GPU, or read large files from your folders.

On Linux, answer yes when setup asks about an NVIDIA GPU. The Mac's GPU needs extra setup.

Code then runs in a sandbox instead of a virtual machine. The sandbox helps keep your computer and data safe by limiting which files and sites the code can reach.